`SummaryIndexedVectorDB.search(query, k=3, similarity_threshold=0.75)` is the Python lookup method in the Claude Cookbook retrieval augmented generation (RAG) guide published July 2, 2024. It scores every chunk by a dot product with the query embedding, ranks the scores from highest to lowest, and collects up to `k` dicts with the keys `metadata` and `similarity`. Chunks scoring below the threshold are skipped, so the list can be shorter than `k`.

```python
similarities = np.dot(self.embeddings, query_embedding)
top_indices = np.argsort(similarities)[::-1]
top_examples = []
for idx in top_indices:
    if similarities[idx] >= similarity_threshold:
        example = {
            "metadata": self.metadata[idx],
            "similarity": similarities[idx],
        }
        top_examples.append(example)
        if len(top_examples) >= k:
            break
```